Marta runs a small travel publisher with a separate guide for each destination. Her developer put all the guides into one search index, and now overview questions come back as scattered snippets, sometimes from the wrong place.

The Claude Cookbook notebook "Multi-document agents" (published March 2, 2024) shows a Python design for large document collections, built with LlamaIndex and Claude Opus 5.5 (`claude-opus-5-5`). It routes each question in two steps. First, a top-level query engine picks one per-document `ReActAgent`, an agent that reasons and calls tools. The notebook has one agent per city. Second, the chosen agent selects either its `vector_tool`, for retrieving specific context, or its `summary_tool`, for summarization questions.

Each agent is linked to an `IndexNode` whose text describes its city, and the top-level engine is built over those nodes:

```python
node = IndexNode(text=wiki_summary, index_id=wiki_title, obj=agents[wiki_title])
objects.append(node)

# after the loop over all cities
vector_index = VectorStoreIndex(objects=objects)
query_engine = vector_index.as_query_engine(similarity_top_k=1, verbose=True)
```